# Glossary: tool permissions in Claude Managed Agents (beta)

**Permission policy.** A setting that controls which tool calls can run. It applies across the agent toolset, MCP toolsets and custom tools, and it has three types, defined next.

**`auto`.** The policy that hands the decision to the server, which can allow a call, deny it, or ask you.

**`always_ask`.** The policy under which no call proceeds until you have approved it.

**`always_allow`.** The policy that lets calls run without being checked. For an MCP server, reserve it for one that you trust.

**Custom tool.** A tool that your application runs itself. Execution happens on your side, so the application should check each call's outcome before running the call.

**`mcp_toolset`.** The entry in an agent's `tools` configuration that represents the tools of an MCP server. A policy placed in its `default_config.permission_policy` field covers that server's tools. The coverage isn't limited to the tools that exist on the day the agent is created: tools that the server adds later fall under the same policy. With `always_allow` in that field, a newly added tool would also run without a check.

**Enabled tool.** A tool that the agent has available. Permission policies act on enabled tools and govern when they run.

**Disabling a tool.** The action that removes a tool from the agent entirely. A permission policy, however strict, is no substitute for it, because a policy never takes a tool away.